"An author checking their own homework" is how Rosa, an engineering manager, describes asking an AI to look for holes in code that it just wrote. Her team uses Claude Code, and she wants a reviewer with no stake in the original design.

The security-guidance plugin for Claude Code does not ask the Claude instance that wrote the code to grade itself. Its check on each file edit is a deterministic string match with no model involved. Its two model-backed reviews, one at the end of each turn and one on commits or pushes that Claude makes, run as a separate Claude call with a fresh context and a security-focused prompt. The reviewer starts from the diff, has no investment in the original approach, and is instructed only to find problems. The plugin is available on all plans, and its reviewer can still miss issues.